When a Claude Managed Agents (beta) agent won't accept the update that enables dynamic workflows, and creating a session with it also returns a 400, check the names of its custom tools. Existing sessions going on as before fits the same cause. A name beginning with `ant__` produces both blocks, and the session check looks at the agent after any overrides. The fix is a single update that turns workflows on and sends `tools` with the offending tool renamed or removed, leaving no `ant__` name.